**Q: So my Amazon orders fell off this week and I honestly can't tell what changed. Is there a quick way to get Claude to look into it?**

With the Amazon Selling Partner plugin, which connects your Amazon Seller Central account to Claude and is currently in beta, you can use this slash command:

```
/sp-sales-drop
```

According to the plugin's marketplace listing, the command diagnoses why your Amazon sales dropped and gives you safe next steps. The listing also says that the plugin's recommendations are grounded in your own data rather than generic advice. `/sp-sales-drop` is one of three slash commands in the plugin, alongside `/sp-fix-listing` and `/sp-stockout-check`.